**Scoping a Claude Code hook to one MCP server or one command**

Some Claude Code hook matchers take names from your configuration instead of a preset list of values. A configured MCP server's name, used as the matcher, restricts a hook to that server on the `Elicitation` event and likewise on `ElicitationResult`. The name of one of your skills or commands restricts a hook to that command, and the event that filters by command name is `UserPromptExpansion`.